**How far back a date picker should reach**

A software vendor ships a transcript browser to several Claude Enterprise customers and hard-codes its calendar to six years. Some customers see mostly empty ranges, and one cannot reach its oldest records.

Retention for local sessions in the Compliance API (Claude Code, Cowork, and other sessions on users' machines) depends on the organization that ran the session:

| Organization setup | Content is stored for |
| --- | --- |
| Default | 6 years from capture |
| Finite custom conversation retention period, set for chats or for all data | That period, whether shorter or longer than 6 years |
| HIPAA readiness enabled | 30 days from capture, or the custom period if it is shorter |

Where HIPAA readiness is enabled, the 6-year default does not apply. The calendar's range should be configurable for each organization.